An image-to-CAD web app, where users drag and drop an image of a metal part and get back a STEP file, is a perfect candidate for a workflow built with the Claude API. STEP is an industry standard for 3D models, and a workflow is a series of calls to Claude through predetermined steps. The fit is good because the developer has a good idea of what to do with the image and can write it in code as a predefined series of steps.